`strictKnownMarketplaces`, the managed allowlist of plugin marketplace sources in Claude Code, controls what users may add. When it is set without `extraKnownMarketplaces`, the key that registers marketplaces, users can still add an allowed marketplace themselves with `/plugin marketplace add`. Claude Code registers just one marketplace automatically, the official Anthropic one, and does so only when the allowlist allows it. Some machines miss that registration, such as those that have only run the VS Code extension.